**Q: People keep mentioning "buying signals" with Lusha's Claude plugin. I'm new to sales. What are they, and how would I know whether one is recent?**

Buying signals are events at a company, or in a contact's career, that help you decide when to get in touch. In the Lusha plugin for Claude they include funding rounds, hiring surges, headcount changes, job changes and leadership moves. Each signal is dated, so you can see when the event happened and time your outreach around it. Lusha's marketplace listing counts 26 dated buying signal types, and its sample prompt asks Claude to report which prospects "raised funding this quarter."